A developer at a software agency wrote a friendly, multi-paragraph explanation for staff whose Claude requests get blocked, with the key instruction in the last sentence. Testers report that the message stops partway and the instruction never appears.

The agency uses Inference hooks, available only to Claude Enterprise organizations, where its own AI security server returns an allow or deny verdict for each governed request. The `deny_reason` text from that server is what the end user sees when the request is blocked, and it is truncated at 500 characters. Anything beyond that point is cut off.

He rewrites the text to fit within 500 characters and moves the instruction to the start. A small Python test guards the limit:

```python
deny_reason = "Remove the unreleased product names, then send your message again."
assert len(deny_reason) <= 500
```